A penetration tester is scoping an assessment of a client's agent system. Her first question is what sits in the place where the agent executes code, and what is kept elsewhere.

In Claude Managed Agents, Anthropic divides the system into two parts that are separate by design. The harness, which Anthropic calls the "brain," calls Claude. The sandbox, called the "hands," is where the agent's code runs. Three things stay outside the sandbox: the agent loop, the session history, and the secrets held in vaults, which are designed to keep credentials out of the sandbox.

The split is one of four security principles, built in because an unattended agent has no person checking every step. It applies whether Anthropic hosts everything, the client hosts just the sandbox, or the client hosts the whole service, so the tester can draw that boundary in any arrangement.